**Q: How would someone reading the daily report know whether a breakdown cause was actually checked by a technician?**

In the claude-for-manufacturing plugin, two fields of the downtime record control this. When `diagnosis_state` is `advisory`, the `daily-production-report` skill attributes the cause as proposed, never as established. The `technician_step` field then explains why the cause is still advice. A value of `pending` means the chain paused and is waiting for the technician. A value of `skipped` means no technician step happened, as in a test, a demo, or a record folded in straight away. For either value, the skill states which one applies beside the cause, and it does so both in the report and on the dashboard. The downtime record contract classes both situations as degrading, not blocking.